**Q: Sticky sessions for MCP elicitation: good idea?**

They are often cheaper than a shared persistent storage layer, but MCP proposal SEP-2322 (created 2026-02-03) lists real costs. Stateful load balancing uses cookies so that the client's follow-up to an elicitation (the server's mid-call request for input) reaches the same instance that received the original request. The load balancers need special configuration and behavior, which is often hard to manage. Normal balancing breaks, so load is spread unevenly and the service costs more to run. Clients need special behavior to propagate the cookies. The tool still has to match the elicitation with the ongoing call; the SDKs had some code for that. SEP-2322 is a Final historical record, and the current MCP specification is authoritative.